**How many model names change when an agent has an advisor?**

*First time upgrading a Claude Managed Agents agent. It has an advisor running on Claude Fable 5.1. Can that stay while the agent itself goes to Claude Fable 5.2?*

It can't, so plan on two changes. The agent's own model is the executor, and a Claude Fable 5.2 executor needs Claude Fable 5.2 or Claude Mythos 5.2 as its advisor. When you change the agent's model to either 5.2 model, set the advisor's `model` to `claude-fable-5-2` or `claude-mythos-5-2` as well. For the overall upgrade, follow the Managed Agents steps for moving an agent to a new model. The Claude Fable 5.2 migration guide covers Messages API code.